After a tweak to a bike-rental booking assistant on the Claude API, the developer runs it a handful of times, sees quick answers, and prepares to report that the goal of "p90 under 10 s" is met. A handful of runs may not support that claim.

A target worded this way fixes two things. One is the metric, meaning which wait is timed, such as time to first visible output or time to finish. The other is the percentile: p90 is the 90th percentile of the timed tasks. The timing data must cover enough tasks to show that percentile before any result can be said to meet it.

Passing the target to `/claude-api latency-optimize` makes it take the metric and percentile from the developer's words, check that the data can show that percentile, start from changes that move it, and say plainly whether each result meets the target.